**When returned coordinates land in the wrong place**

Suppose you upload an oversized screenshot to claude-sonnet-5 and the points it gives back do not line up with your original. The mismatch arises because over-limit images are shrunk automatically, and Claude reports positions within the shrunken picture. To get a 1:1 mapping, perform that same resize on your side and send the result. This practice, resizing before uploading, is what the Claude Cookbook zoom tool does in its Python helper `prepare_image()`, which resizes an image to exactly the size Claude will see.